**Which extra files should ship with a Claude Code plugin besides the manifest and components?**

Two files are named in the distribution advice of the plugin-structure skill's manifest reference, which is in the plugin-dev plugin of anthropics/claude-plugins-official. The first is a README, and its job is to document how to install the plugin and how to use it. The second is a LICENSE file, which the reference says to include in the plugin root, the top-level directory that also contains `.claude-plugin/`. The manifest, `plugin.json`, has its own `license` field, with values such as `"MIT"` or `"Apache-2.0"` in the reference's samples, and the LICENSE file is a separate item recommended for distribution.